**Q: We just folded another team's organization under our parent org. I'm curious whether that shows up in Claude's compliance activity feed, and how I'd know which org was the one that joined.**

It shows up as a `parent_organization_child_attached` activity in the Claude Compliance API feed, `GET /v1/compliance/activities`. This type records that an organization was attached to a parent organization. Two fields describe the two sides. The organization that was attached is in `attached_organization_uuid`, given as a UUID. The parent organization it joined is in `parent_organization_id`, in a form like "parent_org_01HX...". Both are required strings on this activity. To list only these events, send:

```
GET /v1/compliance/activities?activity_types[]=parent_organization_child_attached
```